Model defaults and entitlements are Claude Enterprise controls that Anthropic described on July 2, 2026. They let admins set which Claude model new conversations start with across chat, Cowork and Claude Code, so routine work doesn't necessarily default to the most expensive option. Admins also control which models are available, either to specific roles or across the entire organization.